**Running sessions in an environment versus editing it**

Anyone given a role through single sign-on can run a session in an environment of a self-hosted Claude Managed Agents server, as well as list and read environments. Altering an environment, deleting it, adding a new one, or creating a key for it takes `admin` or the server API key, the two that also have full sight and control of all resources. The remaining roles, `developer` and `user`, are equal to each other here: their reach over vaults, memory stores, agents, skills, and sessions stops at the ones the caller personally created.